Paralegals using a contract-summary tool built on the Claude API complain that each summary takes too long, and the developer has been guessing at fixes by hand. The claude-api skill has a workflow for this: `latency-optimize`, which cuts the time per completed task. Anything typed after the subcommand is taken as the request, whether a path, a change to try, a target or a question:

```
/claude-api latency-optimize make the contract summary step faster
```

A request like that permits uncommitted edits to the working tree, but committing and billed runs each need their own yes. A change counts as a win only when the project's eval shows quality held and a measurement shows the wait fell on this workload. If the complaint were the bill rather than the wait, the sibling workflow `cost-optimize` would be the one to use, since it targets spend.